Jonas, a technical writer, has a validation script bundled with his small Claude Code plugin. He wants it tied to the Write tool without creating another configuration file.

An inline hook in `plugin.json`, the plugin's manifest, does this through three nested levels: an event name, a matcher, and a list of hook actions. The plugin-dev manifest reference shows this example:

```json
{
  "hooks": {
    "PreToolUse": [
      {
        "matcher": "Write",
        "hooks": [
          {
            "type": "command",
            "command": "bash ${CLAUDE_PLUGIN_ROOT}/scripts/validate.sh",
            "timeout": 30
          }
        ]
      }
    ]
  }
}
```

Here `PreToolUse` is the event and `Write` is the matcher. The inner `hooks` array holds a single action whose `type` is `command`, with a `timeout` of 30. The command runs `validate.sh` through bash, and `${CLAUDE_PLUGIN_ROOT}` gives a portable path to the plugin's `scripts` folder.